From over 50% to under 2%: that is the drop in indirect prompt injection success that Anthropic's Zero Trust for AI Agents guide attributes to clearly delimiting untrusted content, using a Microsoft technique named Spotlighting. Indirect injection reaches an agent through external data sources instead of direct user input. The guide raises the figure while recommending that user-provided text, uploaded documents and retrieved content be considered untrusted and validated before they can shape what an agent does, a practice it calls input isolation.